Cutting old messages in application code before each Claude API call restarts the prompt cache each turn. A long conversation can be shortened with fewer restarts by leaving the work to the server. With context editing, the cache restarts only when older content is cleared, and with server-side compaction it restarts only when the history is summarized.